Spend notices on Claude Platform on AWS are emails sent when a monthly spending stop blocks requests, and the audience depends on the stop. A usage tier's spend cap notifies the organization's **Email recipients** and the address used at AWS Marketplace sign-up. An organization spend limit notifies the organization's **Email recipients** and nobody else. A workspace spend limit notifies that workspace's **Email recipients**, or the organization's when the workspace has none, along with the AWS Marketplace sign-up address.